**Why would automated sync matter? All I'm changing is `tunnel.domain` for a Claude Enterprise MCP tunnel, and Argo CD picking it up seems like the goal.**

Picking it up right away is the problem. When you correct a wrong tunnel domain or ID, the edited value is supposed to wait, undeployed, until the procedure reaches its deploy step. Argo CD's automated sync deploys every edit immediately, so it has to be off before you change anything.

Argo CD installs have a second preparation: write down the current value of `setup.skip`, then set `setup.skip` to `false`. With both done, have an Owner read the right values on the correct tunnel's page and edit `tunnel.domain` or `tunnel.id`, whichever is wrong.